# What Claude Does With a Prompt, and What Prompt Caching Keeps

Claude does not begin writing the moment a request arrives. It first preprocesses the input in three steps:

1. **Tokenizing.** The prompt is broken into smaller units of text, called tokens.
2. **Embedding.** Each token gets an embedding, which is a mathematical representation of it.
3. **Adding context.** Claude adds context based on the surrounding text.

Generating the output text is a fourth step, and it starts only after the first three are done. Those first three steps are work performed on the input message alone.

When prompt caching is not enabled, the preprocessing is temporary. Claude sends its response, throws away all the computational work it did on the input, and is ready for the next request. Nothing carries over, so a later request that contains the same text goes through tokenizing, embedding and context work from the start.

Prompt caching is the Claude feature that saves this work for reuse. By drawing on computation from previous requests, it speeds up Claude's responses and reduces the cost of text generation.

A lookup table is a good model for the cache. One side of an entry holds a piece of input content, such as a user message that asks Claude to summarize a long text. The other side holds the tokenizing, embedding and context work done on that content. If the same message shows up again, Claude reuses the stored work. The match has to be exact, and the entry is short-lived: the Claude Academy course "Claude with Google Cloud's Vertex AI" gives the cache a lifespan of 5 minutes.